**Q: I already ran `gcloud auth login`, so I'm good to start Terraform on Anthropic's bucket setup file, right?**

Not yet. Before you run Terraform on `customer-bucket-setup-gcs.tf`, the Claude Console's setup file for Google Cloud customer-owned storage in Enterprise Frontier Safeguards (beta), you need a second login, `gcloud auth application-default login`. You also enable three services on the project: Cloud Storage, Cloud KMS and IAM.

```bash
gcloud auth login
gcloud auth application-default login
gcloud services enable storage.googleapis.com --project acme-claude-storage
gcloud services enable cloudkms.googleapis.com --project acme-claude-storage
gcloud services enable iam.googleapis.com --project acme-claude-storage
```

Replace `acme-claude-storage` with your own project ID. After these five commands, continue with `terraform init` and `terraform apply` in the folder that holds the file.